**Q: Where should I put a setting I'm only trying out for a Claude API latency test? Straight into the app config?**

Keep it in a test runner or behind a flag. A setting that is only being measured belongs there during latency optimization, and the claude-api skill's `/claude-api latency-optimize` workflow handles such settings this way.

Making an edit also doesn't settle anything: it remains a proposal until it has been measured. To measure it, time the current setup beside the change in one run, on the same tasks and from the same client. It counts as a win only once the wait is shown to have fallen on your workload and the project's eval shows that quality held.